`/claude-api build-eval` is the Claude API skill's workflow for building an eval of a Claude-powered app, and its deliverable is a generated report. One of the skill's two builders, `build-report.mjs` or `build-report-lite.mjs`, reads the flow directory and produces that report. A hand-written HTML index page is not an accepted substitute. The user is shown `report.html`, never the raw JSON. When neither `node` nor `bun` is installed, the deliverable becomes a markdown table computed from `results.jsonl` plus the trace file paths, and hand-rolled HTML is still ruled out.